Support for turning thinking off, or turning off only up-front thinking, depends on two things on the Claude API: the model and the effort level. Some models accept such a setting at some effort levels, and other models reject it. These settings also may not combine with per-message effort, the form of effort that changes between user turns while keeping the cached prefix.